Two IAM permissions are required to read Access Transparency events (audit records of human access by Anthropic personnel) on Claude Platform on AWS. Reading the Activity Feed needs `ListComplianceActivities`. Before that, switching on the **Compliance API** toggle needs `UpdateComplianceSettings`; the toggle is on the Compliance page (https://platform.claude.com/data-controls/compliance), reached by entering the Claude Console from the AWS Console with the Admin role. One policy that grants the two permissions together is `AnthropicFullAccess`.